The monitoring dashboard at a translation agency shows fewer bulk Claude jobs than the team knows it submitted. The count stays stuck while more jobs go out. The developer's code calls `client.messages.batches.list()` in the Anthropic Python SDK and reads the `.data` attribute of what comes back.

That attribute is the cause. List results arrive in pages, and `.data` holds only the items on the current page. Indexing into it therefore misses every Message Batch (an asynchronous group of Messages API requests) that sits on another page.

The fix is to loop over the returned object itself:

```python
all_batches = []
for batch in client.messages.batches.list(limit=20):
    all_batches.append(batch)
```

Iterating the return value auto-paginates across all pages, so the full set is collected. The behavior is general in the Python SDK: it applies to the return value of any `list()` call, with batches as one case.